Counting the content block deltas of a Claude API stream and then reading the complete reply can be done in one pass with the C# SDK. The loop handles each event while a `MessageContentAggregator` collects it, and the final `Message` is requested from the aggregator once the loop is over. The link between stream and aggregator is `.CollectAsync(aggregator)`:

```csharp
var aggregator = new MessageContentAggregator();
var count = 0;
await foreach (RawMessageStreamEvent streamEvent in client.Messages.CreateStreaming(parameters).CollectAsync(aggregator))
{
    if (streamEvent.TryPickContentBlockDelta(out var delta))
    {
        count++;
    }
}
Message message = aggregator.Message();
```